The training coordinator at a logistics firm has inherited a folder of old slide files and PDF handouts. Drivers read on phones, dispatchers read on desktop screens, and she wants the material to work for both without rebuilding every page by hand. Docfarm, a plugin in the Claude marketplace, lists a feature for this case. Its listing says it rebuilds static PowerPoint (PPTX) and PDF files into interactive web pages. The result is delivered as a multi-device link, meaning one link intended for different kinds of devices. The listing says the upgrade happens "right inside the chat," so the coordinator does the conversion from her conversation with Claude and then shares the link with drivers and dispatchers in place of the old files.